The Activity Feed in the Claude Platform Compliance API, when it holds zero `anthropic_access` events, shows no access to your data by Anthropic personnel. Two limits apply to that reading. It extends only to what Access Transparency, the feature behind these events, covers. Also, an event can arrive up to 2 business days after the access it records, so a recent view may still be missing.